A radio station's tool tags song requests by genre, and it ran on Claude Haiku 4.5 with no reasoning step. The developer assumed that sending no setting would keep things that way on Claude Haiku 5.5, yet the model now sometimes reasons before tagging.

On Claude Haiku 5.5, adaptive thinking is on unless a request turns it off, so omitting the `thinking` field leaves it active. For a workload that ran on Claude Haiku 4.5 without thinking, or with a small budget to save tokens, the recommended control is effort. Choose a lower level in `output_config.effort`: Claude Haiku 5.5 then thinks less and can skip thinking entirely on simpler requests, such as an obvious genre tag.

Turning thinking off altogether takes an explicit value in the Messages API request:

```json
"thinking": {"type": "disabled"}
```